**Q: Claude API prompt caching: only text edits break it, or settings too?**

Settings too. Changes that invalidate the prompt cache include:

- the `effort` value
- the thinking configuration
- the `speed` setting
- the system prompt
- a tool definition

If you use structured outputs, changing the output format also invalidates the cache for that conversation.

So a request whose messages are untouched can still lose its cache read if you flip one of these partway through. The affected part of the prefix gets written again instead of read. For two of them there are cache-preserving alternatives on models that support them: a mid-conversation system message in place of a system prompt edit, and per-message effort (in beta) in place of a top-level `effort` change.